**Q: I'm new to this. I want my Anthropic federation rule in Terraform to accept only tokens with particular field values, like a specific branch. How do I write that, and does it work for any field?**

Use `match.claims` on the `anthropic_federation_rule` resource. It is a map of `{claim: value}` pairs, each compared by exact match against the top-level claims (the named fields) of the JWT:

```terraform
match = {
  claims = {
    event_name          = "push"
    ref                 = "refs/heads/main"
    repository_id       = "123456789"
    repository_owner_id = "987654321"
  }
}
```

It doesn't work for every field. Only claims whose values are strings can be matched this way. For a non-string claim, switch to `match.condition`, which takes a CEL expression over the claims.